On his first attempt to receive live meeting data from Zoom, a computer science student watches the opening exchange with the server fail. The only clue in the reply is the number 3.

In Zoom RTMS, a handshake that fails with `status_code` 3 means the signature was generated incorrectly, according to the troubleshooting guide in the partner-built Zoom Plugin for Claude (GitHub repository anthropics/knowledge-work-plugins). The correct signature is an HMAC-SHA256 of the message `clientId,meetingUuid,streamId`, keyed with the client secret and output as hex:

```javascript
// Message format: "clientId,meetingUuid,streamId"
const message = `${clientId},${meetingUuid},${streamId}`;
const signature = crypto.createHmac('sha256', clientSecret)
  .update(message)
  .digest('hex');
```

The three values are joined by commas in that order. The client secret is the key passed to `createHmac` and is not part of the message. The student compares his own code with this format line by line.